Claude Tag, which was in beta as of September 2026, brings Claude into Slack as a teammate. When someone mentions @Claude in a channel, it reads the thread, uses the tools that have been connected, does the work, and reports back. Anthropic says that it remembers what happens in each channel, so long-running work never needs re-explaining. It can also watch a channel and step in on its own when it is allowed to.